The Jotform App Builder connector for Claude covers more than the first generation of an app. Its marketplace listing says users can customize layouts, add forms and widgets, manage users and permissions, configure payments and workflows, and publish and share the app. All of this, the listing states, can be done "without coding or leaving the chat."